An error in how a new hire was classified costs a lot when it turns up six months later, and by that point no one recalls who entered it. Classification is one of three payroll values that carry legal and tax consequences; the other two are the pay rate and the start date. That warning belongs to the gotchas file of the hiring-screener skill in Anthropic's small-business plugin, where it supports the rule against pushing a hire into payroll without the owner's confirmation of the exact values.